**I think I found a bug. I passed `created_at[gte]` when listing compliance review notices and got back a notice from before my timestamp.**

That behavior is intentional. On the List Review Notices endpoint of the Claude API's beta Compliance API (`GET /v1/compliance/review/notices`), the `created_at[gte]` filter returns notices created at or after the time you give, plus notices slightly older than that time. The overlap exists so that a client polling for new notices misses none of them.

The consequence is that consecutive polls can return the same notice more than once. Your client should match results by `id` (an `rvn_...` value) to recognize notices it has already handled, instead of treating everything in the response as new.